**Running an npm package from a plugin hook, skill line, or script**

Commands like `npx <package>@1.2.3` or `npm install <package>` draw the finding **Installs code in a way the directory can’t check** from the Claude plugin directory's scan when your organization has Verified status. The remedy is a committed lockfile. From the plugin folder's root, run the first command below, commit both `package-lock.json` and `package.json`, and drop every install command. Use the second command for the pinned package, and the third when the tool lives in the user's own project.

```bash
npm install --save-exact --save-prod <package>@1.2.3
npx -y <package>@1.2.3
npx --no-install <tool>
```